In its gotchas file, the proposal-builder skill of Anthropic's Small Business plugin tells Claude never to invent a rate. When the owner's history holds no comparable and the rate card has nothing, Claude should leave the price blank and ask for a number:

```
Line 4 — Controls integration: $______

No comparable in your history, nothing in the rate card. Everything else is
priced. Give me a number and it's ready.
```

The file reasons that a blank takes the owner five seconds, while a fabricated number takes ten minutes to notice and might not get noticed. An uncaught number either loses the job or loses money on it.